# Design note: writing a reliable config entry for a stdio MCP server

When a Model Context Protocol (MCP) client launches a server over stdio, the server cannot count on the surroundings it had in a developer's shell. These conventions use Claude Desktop's `claude_desktop_config.json`, and the principles carry over to any stdio-based MCP client.

**Paths are absolute.** The client could be started from anywhere, which leaves the server's working directory possibly undefined (`/` on macOS, for instance). An entry for `@modelcontextprotocol/server-filesystem@2.4.1` therefore lists `"/Users/username/data"` in `args` and avoids `./data`. The rule extends to `.env` files. A direct command-line test can hide the mistake, because there the working directory is the place where the command is run.

**Variables are declared.** Only a limited, platform-dependent subset of environment variables is inherited automatically. The `env` key adds variables or overrides the defaults:

```json
{
  "mcpServers": {
    "myserver": {
      "command": "mcp-server-myapp",
      "env": {
        "MYAPP_API_KEY": "some_key"
      }
    }
  }
}
```

**The entry is checked against known startup problems.** Configuration errors include invalid JSON syntax, missing required fields and type mismatches. Environment problems include missing variables, incorrect values and permission restrictions. Path issues include an incorrect executable path, missing files and permission problems, and an absolute path for `command` is worth trying.

**Connection failures follow a fixed checklist.** Check the client logs, verify that the server process is running, test standalone with the MCP Inspector (an interactive testing UI), verify protocol compatibility, and check the per-request `_meta` fields against the `server/discover` response.